**Do Claude API review notices get edited after they're sent?**

*Q: We poll each compliance review notice every hour in case Anthropic updates the wording or moves the respond-by date. Is that the right approach?*

There's no need to re-fetch a notice to catch edits. In the beta Compliance review part of the Claude API, a review notice (the `BetaComplianceReviewNotice` object, a message from Anthropic to an organization about its review cases or the organization as a whole) doesn't change after Anthropic sends it. Once you have read a notice with `GET /v1/compliance/review/notices/{notice_id}`, the content you received, including fields like `message` and `respond_by`, stays as it was sent. A copy you stored the first time remains accurate for that notice.